**Q: The Auto mode server row in Claude Code's `/status` looks fine at launch, then flips to "Not reaching this session" once Claude answers. We go through an LLM gateway and, I think, a corporate proxy too. Where do I look?**

A change to `Not reaching this session` or to `Disabled` after Claude replies calls for a log comparison: take a logged request and its response, and compare them on both sides of the gateway to see what was removed or altered. Also check whether `/status` has a **Proxy** row. If it does and that proxy inspects HTTPS traffic, it can drop fields that auto mode's server-side checks depend on. Ask whoever owns the proxy to run the same comparison on each side of it.